**How should I prepare photos of documents so Claude reads them well?**

*I'm new to sending images through the Claude API. My users photograph printed forms with their phones, and the small print matters. Should I crop tightly around the text to make it bigger?*

Be careful with that crop. Claude's vision capability gives its best results on clear images, so start by filtering out shots that are too blurry or pixelated. When the text is important, check that it is legible and not too small. Enlarging it by cropping has a cost, though: avoid cutting away key visual context solely to make the letters bigger. On a form, keep the labels and headings that give each value its meaning, and ask for a sharper photo when the print is unreadable.